High-growth companies that need technology consulting together with software development over the full lifecycle are the audience of one Claude Marketplace service partner. It delivers intelligent software, cloud solutions, and data and AI solutions, placing its work where product engineering meets cognitive computing. The company is 3Pillar Global, and its tier label in the directory is Select.